`~/.claude.json` is the file where Claude Code stores your account details and per-project state. The `claude import` subcommand reads it to check availability. When the file can't be parsed, `claude import` doesn't offer the recovery dialog that an interactive session shows, so it exits with code 1 and prints:

```text
Could not read Claude Code config — run `claude` with no arguments to recover it.
```

Before v2.1.222, `claude import` with an unreadable config file started an interactive session instead, and that session's recovery dialog dealt with the file.